**A pairing session: why a Claude agent's activity panel shows nothing**

Rhea was testing a research agent on the Claude API with `claude-fable-5-1`. Its activity panel was supposed to list progress updates, the short notes Claude writes between tool calls, but it stayed blank.

"The response has `thinking` blocks, but none of them has text," she said.

Tomas asked which thinking `display` value she had sent. She had sent none. "Then you have `"omitted"`," he said. "Models that write progress updates default to it, and it strips the text from those blocks."

Rhea switched to `display: "updates"`, and the API answered with a 400 `invalid_request_error`. She began hunting for a typo.

"The spelling is fine," Tomas said. "Progress updates are in beta. Unless the request carries `thinking-display-updates-2026-08-18`, `"updates"` is rejected with the error that any unknown value gets."

"Couldn't I use `"summarized"`?"

"Update text comes back that way too, but you would have no means of telling it from reasoning. With `"updates"` and the beta, a `thinking` block that has text is always an update."

The beta fixed the panel, apart from one blank row. Tomas explained that an update block may be empty whichever `display` value is set, and that the panel should draw nothing for it.

Last, Rhea asked whether other models would behave the same way. Tomas listed the ones that put updates in `thinking` blocks: `claude-fable-5-2`, `claude-fable-5-1`, `claude-fable-5`, `claude-mythos-5-2`, `claude-mythos-5-1`, `claude-opus-5-6`, `claude-opus-5-5`, `claude-sonnet-5-6` and `claude-sonnet-5-5`. Models outside that list write such notes as `text` blocks. He added one qualification: Claude Opus 5.6, Claude Sonnet 5.6 and Claude Sonnet 5.5 keep short remarks in `text` blocks, and only their notes that exceed a sentence or two become updates.